# Decision guide: does cross-app mode in Claude for Microsoft 365 fit your work?

Cross-app mode links the Claude add-ins for Excel, PowerPoint, Word and Outlook on paid Claude plans. Four questions help settle whether it suits you.

**Does your task span more than one app?** The mode is built for work where the information sits in one app and the result belongs in another. Claude reads from the first and changes the second in one conversation, so you stop hopping between apps and restating context.

**How do you connect to Claude?** Only a direct sign-in with a Claude account works. If your add-ins connect through an LLM gateway, Microsoft Foundry, Google Cloud Vertex AI or Amazon Bedrock, working across apps is not supported.

**Does the work start in email?** Claude for Outlook takes part in cross-app tasks. Figures in an email thread can be pulled into an open Excel model, and an attached letter of intent can be opened in Word with the Outlook thread already loaded as context.

**Do you rely on Skills?** They keep working. Any Skill enabled in your Claude settings applies during a cross-app task in all four apps, and Claude uses each in the app where it belongs, such as a slide-template Skill in PowerPoint and a modeling-conventions Skill in Excel.

One property applies to the add-ins generally. Conversations are sent to Anthropic, together with attached files and the content Claude reads from open workbooks, documents, presentations, email and calendar.